Owen, a market researcher, hands Claude Code long investigations. He worries that a session could get stuck searching the web endlessly or passing work to helper after helper.

Claude Code 2.1.212 added two limits. A session-wide limit on WebSearch tool calls stops runaway search loops; its default is 200, tunable via `CLAUDE_CODE_MAX_WEB_SEARCHES_PER_SESSION`. A per-session cap on subagent spawns stops runaway delegation loops; its default is also 200, overridden with `CLAUDE_CODE_MAX_SUBAGENTS_PER_SESSION`.

If Owen wants more searches and fewer subagents than the defaults, he can set values of his own choosing:

```bash
CLAUDE_CODE_MAX_WEB_SEARCHES_PER_SESSION=300
CLAUDE_CODE_MAX_SUBAGENTS_PER_SESSION=50
```

The release note on the subagent cap adds that `/clear` resets the budget, so running `/clear` gives Owen a fresh allowance of subagent spawns.